Months of a product designer's work sit in the separate design app that her company used with Claude, and she wants to get those projects out. The standalone version of Claude Design closed on December 14, 2026. On a Claude Enterprise plan, members whose role is set to "Custom" get their features from custom roles, and the capability that covers her need is "Claude Design [standalone]." It lets members move or download projects from the standalone version.

An Owner can turn it on for her role in Organization settings > Roles. The similar names can mislead: Claude Design [standalone] doesn't control Claude Design in conversations and the Artifacts tab. That has its own capability, Design, found under Artifacts. If she also wants to create new designs in conversations, one of her roles must grant Design.